**Where does `await` go when streaming from Claude in TypeScript? One example has it on the call, another doesn't, and I suspect a typo.**

Neither is a typo. The Anthropic TypeScript SDK has two streaming calls with different patterns. With `stream: true`, you await the call itself:

```typescript
const stream = await client.messages.create({
  model: "claude-opus-5-6",
  max_tokens: 1024,
  messages: [{ role: "user", content: "Tell me a riddle" }],
  stream: true
});
```

The `client.messages.stream()` helper isn't awaited. You chain a handler onto it and save the `await` for the accumulated message:

```typescript
const stream = client.messages
  .stream({
    model: "claude-opus-5-6",
    max_tokens: 1024,
    messages: [{ role: "user", content: "Tell me a riddle" }]
  })
  .on("text", (text) => {
    console.log(text);
  });

const message = await stream.finalMessage();
```

In both snippets, `client` is `new Anthropic()`.